**About five references per QuickDesign image edit**

Roughly five is the number of reference photos that the QuickDesign skill describes as well supported in a single multi-reference image edit, where each photo is attached with its own `--reference-image` flag. Adding more carries a cost, because subtle references begin to get dropped. Someone holding a larger set of product photos should, by the skill's advice, pick the angles that carry the most information. The figure is given for edits made with the nano-banana-2 model.